**`tab_id` across browser use members**

`tab_id` is the optional input that names the tab a call should act on in the Claude API's browser use tool (`browser_toolset_20260801`), a set of member tools that your application runs against its own browser. Every navigation, capture, pointer, keyboard, timing, page-reading, form, file, diagnostics and scripting member accepts it. Leaving it out sends the call to the active tab. The tab-management members follow other rules: `switch_tab` and `close_tab` require `tab_id`, while `new_tab` and `list_tabs` take no input at all.